**My app talks to three MCP servers. How does the model end up knowing about the tools on all of them?**

The AI application does the merging. With the Model Context Protocol (MCP), the application (the MCP host) creates one MCP client for each server, fetches the available tools from every connected server, and combines the results into a unified tool registry. The language model has access to that registry. From it, the LLM understands which actions it is able to perform, and it automatically generates the appropriate tool calls as conversations unfold. In your case, the tools listed by all three servers go into one registry.